**Q: Newbie question: sample code for Claude keeps passing a `betas` list with long dated strings. What are those for?**

Those strings are beta headers. On Claude Platform, a beta header gives you access to experimental features and new model capabilities before they become part of the standard API. Per-message effort is one example: this Messages API beta, available on select models, needs `mid-conversation-output-config-2026-07-01`. In the Python SDK:

```python
client = anthropic.Anthropic()

response = client.beta.messages.create(
    model="claude-opus-5-6",
    max_tokens=4096,
    output_config={"effort": "high"},
    messages=[
        {"role": "user", "content": "Name three sorting algorithms."},
        {"role": "system", "content": [], "output_config": {"effort": "low"}},
    ],
    betas=["mid-conversation-output-config-2026-07-01"],
)
```

Drop that header and the request fails with a 400 error, `messages.N.output_config: Extra inputs are not permitted`, where `N` is the `system` message's index. On Amazon Bedrock (`bedrock-runtime`), this value goes in the body's `anthropic_beta` array instead.